**Before I trust a plugin with my month-end close, I want to see what Claude actually does along the way. Is that shown anywhere?**

Yes, in the Claude Academy resource "Using Claude for your small business". It walks through three workflows from the Claude for Small Business plugin (plan payroll, close the month, and get a Monday brief) and shows what Claude does at each step of them. Installation and customization are covered in a separate Claude Academy resource, "How to install and use the Claude for Small Business plugin". Both are "Start here" items in the collection "Claude for small business".